# Decision Guide: Does This Choice Need an ADR?

An Architecture Decision Record (ADR) documents an important decision for future reference. The `stakeholder-update` skill in Anthropic's product-management plugin (anthropics/knowledge-work-plugins on GitHub) recommends writing one when any of these questions gets a yes:

- Is it a strategic product decision, such as which market segment to target or which platform to support?
- Is it a significant technical decision, such as an architecture choice, vendor selection or build vs buy?
- Was it controversial, with people in disagreement? The rationale should be recorded.
- Does it constrain future options, as choosing a technology or signing a partnership does?
- Will people probably question it later? The context should be captured while fresh.

If so, the record takes a title and five sections:

```
# [Decision Title]

## Status
[Proposed / Accepted / Deprecated / Superseded by ADR-XXX]

## Context

## Decision

## Consequences

## Alternatives Considered
```

Context describes the situation and the forces at play, and Decision states the choice directly. Consequences covers positive effects, negative effects or accepted tradeoffs, and what the choice enables or prevents. Alternatives Considered says what each other option was and why it was rejected.

A separate question is whether the decision touches design, marketing, sales or support. These cross-functional partners want to know what is coming that affects them, what to prepare for and how to give input. The skill's partner update template has a part called Decisions made, where each decision appears with its effect on the partner's team. The other three parts are What's coming, What we need from you (a specific ask, with context and a date) and Open for input.